A platform architect has to choose both an AI model and a way to reach it, and he would like to see how another software company made the same two decisions. JetBrains offers one example. According to Anthropic's customer case study, JetBrains evaluated multiple AI models and then selected Claude in Amazon Bedrock. One reason concerned the model: Claude's performance in code-related tasks. The other concerned the service: Amazon Bedrock is AWS's fully managed service, and it provides a Converse API with minimal customization requirements. That low need for customization created substantial development efficiencies for JetBrains. The architect can split his own evaluation along the same line, comparing candidate models on code tasks and separately asking how much custom work each service's interface would take.